Fourteen days is the default window over which the openshell-policy quickstart (anthropics/claude-quickstarts) looks for starting network grants that no session touched. A monthly job illustrates the catch: its rule fires less often than the window, so it is listed for removal, and the way to retain it is to leave that portion of the diff unapplied. Gaps in the usage evidence cause a refusal instead of a result. The command behaving this way is `agentpolicy shrink --profile <name>`.